A 700,000-word text collection would have fit within 1M tokens on Claude models older than Opus 4.7, which held about 750k words in that space. By the newer rule of thumb, roughly 555k words or 2.5M Unicode characters per 1M tokens, the same collection is too large for a 1M-token context window like that of Claude Mythos 5.2. The reason for the gap is the current Claude tokenizer, which Anthropic introduced with Claude Opus 4.7.